**Interview question with a model answer: capping spend in Claude Managed Agents**

*Question.* Your service starts Claude Managed Agents sessions that run without supervision. No session may keep working past a set spend limit, and you must report what each stopped session cost. How would you build it?

*A weak answer* proposes a timer that fetches the session's `usage`, compares it with the limit and sends `user.interrupt` once the number is too high. That puts enforcement in client code, which is the wrong place for it.

*A strong answer* creates the session with a budget. The platform checks consumed list cost ahead of every model request and pauses the work once the cap has been reached, so the session goes idle with `stop_reason: budget_reached`. The candidate should know the unit: budget amounts are cents, so a $5 cap is written `"500"`.

For reporting, the strong answer listens on the session stream, `GET /v1/sessions/{id}/events/stream`. A `session.usage` event, which is a snapshot of cumulative usage, arrives there immediately before the budget idle, so the final cost of the capped work needs no additional request. The same event can be read from the events list at `GET /v1/sessions/{id}/events`. It is absent from the streams of child threads.

*Follow-up: what would you store from that event?* Good candidates name the cumulative token totals and three more items:

- `list_cost`, shaped `{amount, currency}` and rounded to the nearest cent.
- `active_seconds`, the basis for runtime pricing, in which time that threads spend running concurrently counts only once.
- `budget`, echoed back whenever the session has one, which lets the report show the cap beside the cost.